A public library's catalog assistant, written in C#, lets Claude call a shelf lookup tool. After a developer added one line inside the loop to adjust request settings, the lookup stopped running and the chat went nowhere.

That behavior comes from the tool runner, the beta helper in the Claude C# SDK that drives the tool-calling loop. Normally it appends Claude's message and the tool results after each tool-call turn. Calling `SetParams()` or `PushMessages()` inside the loop flags the runner's state as modified. For that turn, the runner skips its auto-append and does not run the turn's tool calls.

The developer has taken over the turn, so the developer's code has to finish it. It must run the lookup, build a tool result, and push both the assistant message and that result with `PushMessages()`. Without those two messages, the conversation won't make forward progress.